Continuing a conversation after a server-side refusal fallback (a Claude API beta) needs a cleanup step in Rust. The reply may contain thinking and tool calls written by the model that refused, and these have to be dropped from `message.content` ahead of any call to `tool_uses()` or `add_message()`. With the beta Rust SDK, the ones to drop are those preceding the block for which `block.kind() == "fallback"` is true. That marker, the `fallback` block, stays in the content.